**Isn't `default` just another word for `off` in Claude Code's Remote Control setting?**

*I assumed picking `default` for "Enable Remote Control for all sessions" in `/config` meant it would never connect on its own.*

The two values differ. `off` records a decision in your user settings to keep auto-connect off. `default` removes your decision altogether. Claude Code then follows the admin default for your organization, if an administrator has set one, and falls back to Claude Code's own default otherwise.

That means `default` can end up turning auto-connect on. When the applicable default is on, Claude Code prompts you in a terminal session before enabling it. One exception applies: with only `DISABLE_TELEMETRY` or `DO_NOT_TRACK` set, your sessions don't auto-connect through either default.